**Subject pattern** and **Advanced match options** are the two match settings for signed-JWT authentication of an app that uses signing in with Claude (beta). The first is compared with the `sub` claim of your back end's tokens, and the second holds claim conditions. Every token from your identity provider that matches is accepted by `auth.claude.com`, so a broad rule is a security risk. Make whichever you use as narrow as your back end allows.